**Monitor tool requirements in Claude Code**

The Monitor tool, used for background watches in Claude Code, has extra requirements in two cases.

- **Version**: v2.1.310 or later is required on Amazon Bedrock, Claude Platform on AWS, Google Cloud's Agent Platform, or Microsoft Foundry, or with `DISABLE_TELEMETRY` or `CLAUDE_CODE_DISABLE_NONESSENTIAL_TRAFFIC` set. The requirement applies when feature-flag fetching is off.
- **Windows**: Monitor is available only when Git Bash is installed.